An evidence-ranked backlog of conversion optimization (CRO) work can be built from the aggregate behavioral clues that Microsoft Clarity provides. Within the Claude marketplace plugin Microsoft Clarity Skills, made by Automations.app, the skill that performs this step of turning clues into a ranked backlog is called clarity-cro-prioritization.